After watching usage for a while, the systems administrator at a marketing agency knows roughly what Claude costs each month and wants a firm ceiling on the design team's spending.

Hard spend caps in Claude Enterprise place ceilings on usage. They can be set for the full organization, for individual users, or for a group. A group cap has a detail the administrator should note: each member of the group gets the limit, so the number chosen applies to every designer individually.

Timing also matters, because caps bind right away. Anthropic's August 2026 cost guide advises setting them once the usage baseline is known, on the reasoning that a sensible limit is hard to choose before seeing a month of real usage.